**The `overloaded_error` event in Claude API streaming**

`overloaded_error` is an event that a streaming Claude API response may send during periods of high usage. In a non-streaming context, the corresponding signal is HTTP status 529. This pairing appears in the evaluation set of the Claude Cookbook guide "Retrieval augmented generation", which was published on July 2, 2024 and written for Claude 3-era models.